Identifiers for the customer's Azure account are passed from Microsoft to Anthropic on each call to Claude made through Microsoft Foundry. The set includes the tenant, the subscription, and the Foundry resource that the call went to. This holds under both hosting options for Claude on Foundry, Hosted on Azure and Hosted on Anthropic.